**Q: I'm curious whether anyone building an app-creation agent has talked about using Claude on Vertex AI together with other Google Cloud services.**

A: Amjad Masad, a Founder and CEO quoted on Anthropic's Claude on Google Cloud page, has. He said: "Our AI agent is made more powerful through Anthropic's Claude models running on Vertex AI." Vertex AI is the Google Cloud platform hosting Claude in that setup. According to Masad, the integration lets his company easily connect with other Google Cloud services, and he named Cloud Run as an example. He described these services as working together behind the scenes "to help customers turn their ideas into apps."